**Q: `user_profile_id` on `anthropic_beta_workspace`: just informational, or does it affect my API calls?**

It affects them whenever it has a value. In the Anthropic Terraform provider's `anthropic_beta_workspace` data source, `user_profile_id` is a read-only String holding the ID of the user profile attached to the Workspace, and it is null if the Workspace has none. When a Workspace does have a user profile, every inference request sent through that Workspace must name that profile. Reading `user_profile_id` from the data source therefore tells you whether the requirement applies to a given Workspace and, if it does, which profile your requests have to name.